Iterative refinement chains prompts together so that Claude revisits its own work. An earlier output is supplied as input to a follow-up prompt, which asks Claude to verify or expand on its previous statements. This can catch and correct inconsistencies. It is counted among the advanced techniques for minimizing hallucinations, the factually incorrect or context-inconsistent text that language models sometimes generate, and it reduces them without guaranteeing their removal.